**Q: What can make one Claude Code session throw away a message that another of my sessions sent it? I'd like to know all the possible causes.**

When a recipient's inbox drops a cross-session message (one Claude sends between your sessions on the same machine), the report can give one or more of four reasons after a dash:

- `its queue of undelivered peer messages was full`: the recipient was already holding as many undelivered messages as its queue allows.
- `you sent faster than that session accepts`: messages came in above the rate the recipient takes from a single sender.
- `it repeated your previous message`: the text matched one sent to that recipient shortly before.
- `a relay loop between sessions was cut`: it extended a long reply chain that can be cut off, such as one including a session beyond this machine.